**Who can shrink a plugin's per-session tokens, and how**

What can be done about a Claude Code plugin that adds too many tokens to each session depends on the person's role. Users who don't maintain it are limited to disabling or uninstalling it. Maintainers can break a large plugin into smaller ones, letting people install just the components they want, or trim the descriptions of skills and agents, though an over-trimmed skill may no longer trigger. Either maintainer change reduces the figure that `claude plugin details` calls always-on.